A coding bootcamp's feedback bot reviews student projects and screenshots on Claude Sonnet 4.6. In a trial on Claude Sonnet 5, the same submissions register far more tokens, and the developer suspects duplicated input.

The tokenizer explains it. Claude Sonnet 5 uses a new one that yields about 30% more tokens than Sonnet 4.6 for the same text, and Claude Sonnet 5.5 shares it. Token estimates need recalculating for either model.

Both cost $2 / $10 per million tokens (input / output), with 1M context and 128K max output. Only Sonnet 5.5 of the two has cache reads at $0.10, which matters if the grading rubric is cached.

Sonnet 5 offers near-Opus quality on coding and agentic work, high-resolution vision (2576px) for the screenshots, and `effort` levels `low`, `medium`, `high`, `xhigh` and `max`.